Merging PDF files, signing them, extracting their content, and creating, reading or editing them from code are the jobs of the DevExpress PDF Document API. For .NET applications built on that API, the Claude marketplace plugin DevExpress Office & PDF File API includes a skill called `devexpress-office-file-api-pdf`. It is separate from the plugin's `devexpress-office-file-api-pdf-new` skill, which targets the new `DevExpress.Docs.Pdf` API.